**Can you give me a concrete case of Claude tracking down a bug that only showed up in production?**

The Claude with Amazon Bedrock course has one. Its chatbot application generated spreadsheets correctly in local testing but failed silently after deployment to AWS Amplify. Running in an automated debugging workflow, Claude discovered that the production environment was using an invalid model identifier. The cause was a typo in a model ID that was referenced only in production configuration. Claude found the correct model ID format and updated the configuration file, and the fix was committed with an explanation of what went wrong and how it was resolved.